During a cleanup, someone at a hotel chain disabled an encryption key. The concierge chatbot, built on Claude Platform, kept answering guests, so the on-call developer assumed the key was unused. Less than an hour later, requests to the workspace began failing.

The key was the workspace's customer-managed key, a control covered alongside Enterprise Frontier Safeguards (EFS, in beta). On Claude Platform, the Claude API set up in the Claude Console, revoking or disabling the key after it has taken effect doesn't necessarily stop traffic at once. Requests can keep succeeding for up to an hour. After that, requests to the workspace fail.

Successful calls just after a key change therefore don't prove that the change was harmless. When failures follow within the hour, the developer should check whether the key was revoked or disabled, then follow Anthropic's recovery steps under "If your key stops working."